Six model IDs outside the Opus, Sonnet, and Haiku lines can direct a browser that a developer's application runs. They come in matching versions: `claude-fable-5` and `claude-mythos-5`, `claude-fable-5-1` and `claude-mythos-5-1`, and `claude-fable-5-2` and `claude-mythos-5-2`. These Fable and Mythos models are all supported by the Claude browser use tool, which a Messages API request enables with `{"type": "browser_toolset_20260801"}` in its `tools` array.